The skill-creator plugin's analyzer agent examines each benchmark expectation (a pass-or-fail assertion about a run) across all runs in the with_skill and without_skill configurations. An expectation that always passes in both may not differentiate skill value. One that always fails in both may be broken or beyond capability. A highly variable expectation points to a flaky expectation or to non-deterministic behavior. This check is Step 2 of the benchmark process, Analyze Per-Assertion Patterns.